A developer using Claude Desktop on Claude for Government gets Code sessions on the local machine by default. Working on a remote server over SSH requires the agency to permit particular hosts through Claude Code's managed settings on that device; until then, SSH remote sessions are unavailable. On a Windows device provisioned through device management, running a session inside a Windows Subsystem for Linux (WSL) distribution is also disabled by default.